Who keeps track of a conversation with Claude, the application or the server? Unless a message thread is used, the application does. Each request to the Claude Messages API has to carry every prior user and assistant turn in its `messages` array, followed by the newest input. On the fifth exchange of a chat, for instance, the four earlier exchanges are sent again. This requirement exists because the API is stateless.